A rotation student starts training a model on an unfiltered single-cell chromatin matrix. The first run crawls along, and a second attempt crashes for lack of memory. The troubleshooting table in the PeakVI reference of the scvi-tools skill, part of Anthropic's bio-research plugin, traces both symptoms to the size of the peak set.

According to that table, slow PeakVI training is caused by too many peaks, and the fix is to subset to the top 50k peaks. A memory error comes from a large peak matrix, and the fix is to use sparse format and reduce the number of peaks. The reference's code for keeping the most accessible peaks ranks them by total accessibility across cells:

```python
peak_accessibility = np.array(adata.X.sum(axis=0)).flatten()
top_peaks = np.argsort(peak_accessibility)[-50000:]  # Top 50k peaks

adata = adata[:, top_peaks].copy()
```